A developer with a working MCP server who wants people to install it in Claude Desktop with one click converts it into a desktop extension. The conversion has two steps. First, the server's directory gets a file holding the required metadata, named manifest.json. Second, the server is packaged with this command:

```
mcpb pack
```